**Q: Checking my understanding of Anthropic's Small Business plugin: business-pulse is for the finance picture, and growth-pulse is the one for marketing and sales questions. Correct?**

Correct. growth-pulse is described as the growth-side twin of business-pulse, which covers the finance side. It is meant for moments when an owner asks how marketing or sales is performing, whether a campaign paid off, where leads are coming from, why the pipeline is stalling, or which products are moving. Typical triggers are "is my marketing working," "growth check," "how's the funnel," and "where should I put my money next month." The skill is also intended for cases where the owner names only a single channel rather than asking about growth overall.